A utility-comparison site runs an unattended weekly job in which Claude walks through energy providers' tariff pages. Nobody watches the run. The developer wants to know whether the automatic screening of page content can be switched off for this job.

The screening comes with the browser use tool (`browser_toolset_20260801`). Anthropic's classifiers scan what the browser returns, such as page text or screenshots, for potential prompt injections, meaning instructions planted in page content. On a match they steer the model to check whether the instruction really came from you before acting on it.

This protection isn't ideal for every use case, and one without a human in the loop is an example. To opt out and turn it off, contact support at https://support.claude.com/en/. The job's own precautions, including an isolated browser, a domain allowlist, and URL scheme checks, remain important even while the classifiers are on.